**Q: Customer just finished the Terraform run for their Google Cloud Storage bucket. Can I hit Test setup right away?**

Give it 10 minutes first. For a customer's Google Cloud Storage bucket with Enterprise Frontier Safeguards (EFS, in beta on Claude Platform), the grants need that time to take effect after the customer confirms that they ran the setup. Then click **Test setup** in the Claude Console.

The wait is the same when you use the Admin API: let 10 minutes pass, then activate the customer's bucket as you would your own. The Amazon S3 steps don't include this delay; there you test or activate once the customer confirms.